**What per-token rates sit behind Anthropic's refusal and fallback pricing example? I want to reproduce the arithmetic.**

Three rates, all in USD. Claude Opus 5.5, the model that declines, is priced at $4 per million input tokens. Claude Opus 4.8, the model that answers the retry, is priced at $5 per million input tokens and $25 per million output tokens.

Apply them to 20,000 uncached input tokens, assumed to be the same count on both models, and a 1,000-token answer. The refusal comes to $0.08 when it's billed, the retry's input to $0.10, and the retry's output to $0.025. The refusal in the example arrives before any output, so no Claude Opus 5.5 output rate enters the calculation.